**I'm new to this deployment and was told our MCP tunnel might have the wrong domain or ID. Where do I look up the right ones in Claude Enterprise?**

The correct values are on the tunnel's own page in claude.ai. That page is opened from **Organization settings > Tunnels**, at https://claude.ai/admin-settings/tunnels, by someone with the Owner or Primary Owner role.

If you hold neither role, ask an Owner to open the correct tunnel's page and read you the tunnel domain and tunnel ID. Compare them with what your install is configured with. The same page is where the Owner later checks whether your install's connect token and certificate authority (CA) fingerprint are present on that tunnel.